**Q: Click accuracy with Claude's computer use tool is bad across the board for us, with no pattern to the misses. Where would you look first?**

Check the resolution of the screenshots you return. When accuracy is consistently poor, the likely cause is that the resolution is too low. Set 1280x720 as a baseline and compare the results.

That size is one of the two recommended for general desktop tasks, along with 1024x768. For web applications, 1280x800 or 1366x768 are the suggested choices. Don't overcorrect, though: resolutions above 1920x1080 are best avoided because they can cause performance issues. If a pattern does appear, such as a steady offset in one direction, suspect coordinate scaling instead.